Claude may be off for a while in the new channel when you move a Claude Tag channel resource in Terraform (beta API, Claude Enterprise only). The gap runs from the second apply to the third, and occurs if the opening apply set `enabled = false`, which is needed when Claude is on in the old channel. That opening apply also sets `deletion_protection = false`. The second changes `slack` to the new IDs, and the last restores `deletion_protection = true` with the right `enabled` value. This three-apply sequence is channel replacement.